Yusuf's diagram for a brewery-tour scheduling agent on Amazon Bedrock shows a folder labeled "notes" inside the sandbox, where the agent would keep each guide's availability from week to week. He has also written `agent-memory-2026-07-22` in the margin. Both details need correcting.

What he wants is a Claude Managed Agents memory store, which preserves information across sessions and is in beta for all models on Amazon Bedrock. Bedrock handles it in its own way:

- Memory store requests use the beta header `managed-agents-2026-04-01`. The header `agent-memory-2026-07-22`, which the other three supported platforms require, shouldn't be sent there.
- No directory is mounted in the sandbox for the store. The agent reaches it through memory tools that the service runs.

Yusuf redraws the folder as service-run memory tools and follows AWS's documentation for the setup.